**Attached files and project folders in Chat (Claude Desktop on 3P)**

Attached files and project folders are both read-only for Claude in a Chat conversation in Claude Desktop on third-party (3P). Attached files are those the user adds to the conversation. Project folders are folders added to a project in Claude Desktop, and they are reachable only from a conversation inside that project. Claude can list the files in those folders and read them, but it cannot change them.